Which tool class a Claude API request needs in Java depends on the endpoint being called. For a call through `client.beta().messages()`, the Anthropic Java SDK offers classes prefixed `BetaTool` in `com.anthropic.models.beta.messages`. A non-beta call through `client.messages()` draws instead on classes prefixed `Tool` in `com.anthropic.models.messages`. The non-beta bash tool, for instance, is `ToolBash20250124`, and the non-beta text editor tool is `ToolTextEditor20250728`.

```java
// non-beta bash tool class
import com.anthropic.models.messages.ToolBash20250124;
// package holding the BetaTool* classes
import com.anthropic.models.beta.messages.*;
```